`components` is an array on each plugin version object in the Claude Enterprise Plugins API, and it itemizes what that version contains. Every entry has a `type`, a `name` and a `description`, and the description can be `null`. Example types include `skill`, `mcp_server` and `command`:

```json
"components": [
  { "type": "mcp_server", "name": "crm", "description": null },
  {
    "type": "command",
    "name": "call-prep",
    "description": "Builds a one-page brief for an upcoming call."
  }
]
```